Ines maintains an open-source library and triages bug reports on Friday mornings. Her routine is to copy issue text out of the browser and paste it into her terminal session piece by piece.

In Claude Code, the `@` syntax that references local files and directories can also reference MCP resources. MCP is an open standard, and an `@` reference lets her point to an MCP resource from within a message:

```text
Show me the data from @github:repos/owner/repo/issues
```

Here the text after `@` identifies an MCP resource rather than a path on disk such as `@src/utils/auth.js`. Ines writes the reference inline, in the same sentence as her request, just as she would when mentioning a file from her project.